To keep students from handing their thinking over to AI, one K-12 platform directs them toward other uses: getting early feedback on an assignment, or generating images and thought partnership that deepen their work. Teachers guide the experience, and Anthropic's case study says that these guardrails help kids build AI habits grounded in integrity. The platform is MagicSchool, a Claude-powered copilot that helps teachers create responsible AI experiences for students.